Retail leaders who want a structured way to bring AI into their companies are the intended readers of a guide in the resources area of claude.com. The method it describes came out of work that Anthropic did alongside retail leaders like Shopify, L'Oréal, and Lotte Homeshopping, according to Anthropic's own account. That document is titled The Enterprise AI Transformation Guide for Retail.